A developer runs a nightly job that summarizes customer reviews for a furniture shop. The job calls the Claude API with a key pasted into the CI system's secret store, and every few months someone has to remember to replace it. Last spring the key ended up in a build log.

Workload Identity Federation (WIF) fits this job. It authenticates workloads to the Claude API with short-lived OpenID Connect (OIDC) tokens. Those tokens come from an identity provider the team already operates, which can be AWS IAM, Google Cloud, or any standards-compliant OIDC issuer. With WIF there is no static secret to mint, store in CI, rotate, or leak. The team sets up a service account, a federation issuer and a federation rule in the Claude Console, and the job then proves its identity with a token from its own provider.